**New to Zoom SDKs and stuck. I heard there's a developer forum as well as a support site. True?**

Yes. The partner-built Zoom plugin for Claude, a plugin for planning, building and debugging Zoom integrations, names two help channels in its SDK logs and troubleshooting reference. Developer support is at https://devsupport.zoom.us/, where you open a support ticket. The developer forum is at https://devforum.zoom.us/, where you post your question. For Web SDK problems, the reference says to include relevant logs and the Web Tracking ID when you ask for help. That ID is the value of the `x-zm-trackingid` response header, and it helps Zoom support trace your session.